An agent for every job, department, role, and process is the stated aim of the team building on Claude at Impel, a vertical AI company serving automotive dealers and OEMs. To decide what to build, leadership revisits the scoring of its agent portfolio each month, weighing it against the new problems that have come up in the business. Anthropic's customer story on Impel describes both the goal and the monthly re-scoring.